**Model by model: long tasks at Jane Street**

Anthropic's case study of the trading firm Jane Street follows one theme across several Claude models, namely how well AI agents handle long, multi-step tasks.

**Claude 3.7 Sonnet.** Adopting this model brought Jane Street a step-change in agent performance on such tasks. Agents could take a job from beginning to end, and they did so without halting midway or requiring rework.

**Claude Fable.** The case study credits Claude Fable with enabling agents to take on longer, multi-step tasks. It also says that Fable has reduced the time Jane Street spends running experiments and testing new financial tools, which matters to a firm whose edge depends on research speed.

**Claude Fable 5.1 compared with Claude Fable 5.** Jane Street tested both versions on an internal agentic coding evaluation, a harder test that the firm built after models outgrew its earlier ones. Fable 5.1 improved on Fable 5's score by 32%.

**Readability in Claude Fable 5.1.** Craig Falls, who is Head of Quantitative Research at Jane Street, described a difference in how easy the model is to follow as its work continues: "While prior models became hard to follow the longer they worked, Fable 5.1 remains readable over long, multi-step tasks."